A support technician at a crane rental company can see in the Claude event log that a chat was created two years ago, yet fetching the chat itself returns nothing. The Compliance API has six separate retention horizons, so an event can outlive the content it describes:

| Data | Retained for |
| --- | --- |
| Activity Feed records | 6 years |
| Chat, file and project content | The organization's claude.ai retention policy, unless a user deletes it sooner |
| Local session transcripts (users' machines) | 6 years by default; a finite custom conversation retention period overrides this; 30 days with HIPAA readiness enabled |
| Remote (cloud) session transcripts other than Claude Tag | No default period |
| Claude Tag session transcripts | No default period; deleted with their channel or Slack workspace |
| Content hard-deleted through the Compliance API | Not retained |

The technician should check the chat against the second row, because the 6-year figure for the event does not cover it.